An estimator needs to ask a customer about several gaps in a request for quote and later wants to know how long the customer has been silent.

The intake form contract in the claude-for-manufacturing plugin covers both needs. The `open_questions` field is drafted as sendable email text, not a bullet list of field names.

Two further fields record the sending. `questions_sent_at` is a timestamp with zone and `questions_sent_by` is a string; they say when, and by whom, the open questions went to the customer. Both are required once Gate 1 of Chain 1 (RFQ to quote) is passed, and they are set when the estimator says they sent the questions. The stale clock, which concerns an inquiry waiting on the customer, starts at that point.